**I set `FORCE_HYPERLINK=false` a while back and Claude Code kept printing clickable links, so I figured "false" doesn't work. Was I doing it wrong?**

Your value was reasonable; earlier versions treated it as turning hyperlinks on. Claude Code 2.1.314 (October 30, 2026) changed `FORCE_HYPERLINK=false` to turn hyperlinks off, and it gave the values `no` and `off` the same meaning. On that version or later, any one of these disables them:

```
FORCE_HYPERLINK=false
FORCE_HYPERLINK=no
FORCE_HYPERLINK=off
```

If links still appear, check your installed version with `claude --version`.